**Q: The clearance triage says I need a trademark attorney. I don't have one. Where does it suggest looking?**

A: The non-lawyer gate of the `clearance` skill, in the ip-legal plugin of Anthropic's claude-for-legal repository, names your professional regulator's referral service as the fastest starting point for finding a licensed attorney, solicitor, barrister or other authorised legal professional. It lists these by jurisdiction:

- **US:** the state bar
- **England & Wales:** the SRA or the Bar Standards Board
- **Scotland, Northern Ireland, Ireland, Canada or Australia:** the Law Society
- **Elsewhere:** your jurisdiction's equivalent

The skill adds that INTA, the International Trademark Association, maintains a member directory of registered trademark practitioners. This guidance appears when the user's Role is Non-lawyer.